**Closing the Claude API as a data exit**

Code in a self-hosted Claude Managed Agents (beta) sandbox can move data out by calling the Claude API with its own Developer API key. To prevent that, give every sandbox a proxy that runs outside it and passes along only the calls belonging to its session. Then block each other route to the API, so the proxy is the sole way through. For a setup that does this with a spawn script (your script that starts a sandbox for a session), look at the NVIDIA OpenShell sandbox example in `anthropics/claude-quickstarts`.